**One of our Rust services must stay on a pre-4.6 Claude model on Amazon Bedrock for now. Does the current `anthropic` crate need anything extra?**

Yes, one header on the call. For Claude 4.6 and earlier on Amazon Bedrock, the Claude API Rust SDK (beta) needs `anthropic-version` added with `.header(...)`, and the value depends on the module that built your client. Add `.header("anthropic-version", "bedrock-2023-05-31")` to the call, unless you use the `bedrock_mantle` module, where it becomes `.header("anthropic-version", "2023-06-01")`. Pinning an earlier SDK version is not an alternative, because no older Rust release exists for this purpose. The official SDK starts at `anthropic` 0.1.0, and the 0.0.x versions are a community crate with a different interface.